A game studio wants an agent to work on build scripts kept on the studio's own Git server. On its freshly installed self-hosted Claude Managed Agents server, every repository it tries to attach to a session is turned away.

That is the starting behavior: `git.allowed_hostnames` has no default, and without it the server accepts no repositories at all. The setting (environment variable `CMA_GIT__ALLOWED_HOSTNAMES`) lists the Git hosts that a session's repositories can be on.

```yaml
git:
  allowed_hostnames:
    - github.com
    - git.example.com:8443
```

Matching is exact. Wildcards aren't available, and listing `example.com` would not admit `git.example.com`, since an entry doesn't cover its subdomains. Ports follow a simple rule: a bare hostname such as `github.com` allows port 443, while an entry that names a port allows that single port, here 8443. After editing the settings file, restart the servers and check that they started.